**Allow API keys and sign-ins from any organization**

**Allow API keys and sign-ins from any organization** is a setting that you turn on for the claude.ai organization that runs your sessions, letting Claude Code cloud sessions use any organization's keys. Turning it on isn't recommended: everyone in the organization loses the security protection that blocks other organizations' credentials. Affected products include:

* Claude Code cloud sessions and cloud scheduled tasks
* Cowork cloud sessions that a person, a schedule, or a trigger starts
* Claude Tag in Slack
* Code execution in Claude chats